# Post-incident review: a cleanup script let Claude answer around Slack guests

**Background.** Claude Tag settings control whether Claude is on in Slack and how it behaves. Our scripts edit them through the Claude Tag API, which is in beta and limited to Claude Enterprise organizations.

**What happened.** A design channel stored a guest policy of `restrict`. The guest policy sets what Claude does while a Slack guest is present, and `restrict` keeps Claude from answering then. A Python cleanup job that was meant to remove leftover overrides sent this argument for the channel:

```python
settings={"guest_policy": None}
```

Claude later answered in that channel while a guest was in it.

**Why.** The author thought `None` meant "leave unchanged". An update actually distinguishes three cases. A setting sent with a value changes, an omitted setting keeps its value, and a setting sent as `null` (`None` in Python) is inherited again. The channel therefore fell back to its workspace and the organization's Slack defaults, which an organization owner sets in claude.ai. Clearing `restrict` can let Claude answer with a guest present, just as clearing a stored `false` can turn Claude on.

**Fix.** We moved the rule up to the workspace, where it covers each channel that has no guest policy of its own:

```python
import anthropic

client = anthropic.Anthropic()

workspace = client.beta.organization.claude_tag.slack_workspaces.update(
    "slws_011CZkZnWa7xPc3uJfZe5LgT",
    settings={"guest_policy": {"type": "restrict"}},
)

print(workspace.settings.guest_policy)
```

We warned the teams first, because changing a workspace's guest policy can end Claude's running sessions in the channels that inherit it. The same change on a single channel can end sessions in that channel.

**Follow-ups.** The job now omits settings that it doesn't mean to touch. It also treats a rejected request as a complete failure, because one rejected setting means the API stores none of the settings for that channel or workspace.